The `linkedin-account-audit` skill is part of LinkedIn Ads Skills by PaidSync.ai, a plugin in the Claude marketplace. As its listing describes it, the skill audits a LinkedIn Campaign Manager account end to end, and conversion tracking comes first. The areas it covers also include campaign groups and objectives, targeting and audience size, Audience Network and Audience Expansion, and bid strategy.